`sessions.update` is the only call needed to restart a Claude Managed Agents session (beta `managed-agents-2026-04-01`) that went idle with `budget_reached`. Once it lifts `max_list_cost` above the consumed list cost, the session moves from `idle` back to `running` by itself and continues the turn that the cap cut short. No follow-up user message is required. This Python example sets a $5.00 cap (amount in cents) and sends nothing else:

```python
client.beta.sessions.update(
    session.id,
    budget={"type": "limit", "max_list_cost": {"currency": "USD", "amount": "500"}},
    betas=["managed-agents-2026-04-01"],
)
```